**`--kill-session-after-min` on the self-hosted runner**

`--kill-session-after-min` is a flag of the Claude Code self-hosted runner. Claude Code 2.1.260 (September 3, 2026) changed how it treated a session that was only waiting on its user. Such a session was now released, meaning paused and resumable on the next message. Earlier, the runner had killed it and reported a failure.